**Briefing: four hazards in automated CAD variant generation**

*Subject: safeguards in the design-space-explore skill of Claude for Manufacturing, an Anthropic plugin*

The skill generates variants of an engineer's base CAD model and records them in a variant manifest for later scoring. Its instructions to Claude address four hazards.

**Runaway volume.** Over a live CAD connection, 3,000 low-value variants are exactly as easy to make as 30 good ones. A file export imposes a natural ceiling and a live connection does not, which leaves asking the engineer first as the only check. Claude must compute the real count and show it, because a description can hide the size of a plan: five parameters at five values each multiply out to 3,125 combinations.

**Damage to the base model.** Each variant is a new document or a clearly named configuration, never an in-place edit. As each one completes, Claude states what was created and gives its document reference. The engineer continues working from the base after the run, and running the skill again cannot recover from an accidental edit, because the required input would already be gone.

**Ambiguous silence.** A batch of a few dozen variants can run for minutes. Claude reports progress along the way, since otherwise an observer cannot distinguish a stalled connection from a slow but working one.

**False winners.** In the manifest's `properties` field, a value that the CAD model couldn't compute is omitted and never set to zero. An entry of `mass: 0` reads as massless. On a lower-is-better weight criterion, it would hand an outright win to a variant that nobody was able to measure.